`pdf-editor` is the example skill that the skill-creator guide in Anthropic's plugin-dev plugin uses to show when a Claude skill should bundle a script. The skill is meant to handle queries like "Help me rotate this PDF." Analyzing that query shows that rotating a PDF requires re-writing the same code each time. The guide concludes that a `scripts/rotate_pdf.py` script would be helpful to store in the skill's folder of executable code.